A batch job in C# that logs its standing against Claude API rate limits after each call looks at response headers that share a common prefix. With Anthropic's C# SDK, the call goes through `client.WithRawResponse`, and the result's `TryGetHeaderValues` method fetches a header by name. The prefix is `anthropic-ratelimit-`, as in `anthropic-ratelimit-requests-remaining`.

```csharp
// response comes from client.WithRawResponse.Messages.Create(...)
if (response.TryGetHeaderValues("anthropic-ratelimit-requests-remaining", out var values))
{
    Console.WriteLine($"Requests remaining: {string.Join(", ", values)}");
}
```